`@beta_tool`, a decorator imported from `anthropic`, is the first step of the tool runner pattern in the Python SDK for the Claude API. It turns a normal function into a runnable tool and derives the input schema from the signature. The decorated functions go into `tools` of `client.beta.messages.tool_runner()`, and `.until_done()` returns the final message.

```python
import json
import anthropic
from anthropic import beta_tool

client = anthropic.Anthropic()

@beta_tool
def list_calendar_events(date: str) -> str:
    """List all calendar events on a given date.

    Args:
        date: Date in YYYY-MM-DD format.
    """
    return json.dumps({"events": []})

final_message = client.beta.messages.tool_runner(
    model="claude-opus-5-6",
    max_tokens=1024,
    tools=[list_calendar_events],
    messages=[{"role": "user", "content": "What is on my calendar on March 30, 2026?"}],
).until_done()
```